A contracts attorney at an equipment lessor wants one tidy sentence: "Section 4.2 requires payment within 30 days upon invoice receipt." Rereading the agreement, he sees that the 30 days appear in a different section.

The demand-draft skill in the claude-for-legal litigation-legal plugin requires that a pinpoint cite, a reference to a specific provision, support the whole proposition. For his sentence, the cited section must cover the obligation, the trigger and the window. If it covers only one, there are two fixes. He can split the cite, as in "Section 4.2 (payment obligation); Section 4.3 (30-day window)", or he can narrow the proposition to what the section says. The skill explains the risk: a cite that backs only part of the demand lets the counterparty reply with the full text and flip the posture.